**Q: Our internal systems can't easily be replayed, and faking real user behavior is hard. How are we supposed to run task-completion evals for an agent?**

Anthropic acknowledges the difficulty. Its October 2026 article "Building agents: When to fold subagents into your main agent loop" notes that task-completion evals, which matter most when comparing agent architectures, can be complex in environments where internal systems are difficult to replay and user engagement is difficult to simulate. One approach that Anthropic says has worked for it internally is to record timestamps on important events. Those events can then be replayed later and run as targeted evals.